**With proxy-only egress active on the Claude apps gateway, do I still need `use_proxy: true` for sign-in traffic?**

You don't. Proxy-only egress (v2.1.277 or later) is the mode in which the Claude apps gateway passes hostnames to your forward proxy without resolving them. While it is active, requests to the identity provider (IdP) follow the proxy, and each IdP hostname reaches the proxy unresolved. To keep IdP requests direct, opt out in `gateway.yaml`:

```yaml
oidc:
  use_proxy: false
```

Turn proxy-only egress on only when the proxy's allowlist is at least as strict as the gateway's own check. The gateway doesn't check the address a proxied hostname resolves to in this mode, and a proxy that connects anywhere it's asked removes the SSRF guard for the requests it carries.